**Q: Which per-channel settings can I read for Claude Tag through Terraform, and when a setting is defined at more than one level, who wins?**

The `anthropic_beta_claude_tag_slack_channels` data source in the Anthropic Terraform provider exposes six read-only attributes under `items.settings`: `enabled` (whether Claude is on), `environment_id`, `guest_policy`, `instructions`, `model` and `reply_mode`.

A channel has settings levels above it, and for four of the attributes (`enabled`, `environment_id`, `guest_policy` and `model`) the nearest settings level that sets the value decides. The other two work differently. Text in `instructions` is joined from every level that sets it, broadest first, and `reply_mode` is stored only by a channel, with no level passing one on.